**Q: I figured `!mute` would hush Claude Tag across our whole Slack channel, but nothing happened when I tried it. Is it broken?**

It's working as designed. The `!mute` command applies to one thread at a time and does nothing at a channel's top level. Used inside a thread, it silences Claude there entirely, which goes further than asking Claude to respond only when mentioned. To turn the thread back on, send:

```text
@Claude !unmute
```

An @-mention that carries a request also ends the mute. For a quieter channel overall, set the channel's **How Claude participates** setting, which controls when Claude replies to channel messages, to **Only when @-mentioned**.